Aiko followed up on a DSA key error in Claude Desktop by creating an ECDSA key, loading it with `ssh-add`, and adding it to her server's `authorized_keys` file. Before returning to her SSH session, she wants to know whether the new key works.

She tests it with a plain login from a terminal on her computer, using PowerShell on Windows. The command is `ssh <host>`, where `<host>` is the connection's **SSH host** value. If she used `-p <port>` when adding the key, she passes the same port now. For a host named `devbox` on port 2222:

```bash
ssh -p 2222 devbox
```

If she is signed in without entering her account's password, the key works. She then quits and reopens Claude Desktop, and leaves the DSA key where it is, including in her SSH agent, which may have her only copy.